When tracing or mocking tools built on patching `httpx` stop seeing calls from `anthropic` Python SDK 1.x, hunting for an instrumentation package named `*-httpx2` is the wrong direction. Should you consider one anyway, first confirm that it is an actual release with real contents. The remedy keeps the existing tools and makes `httpx` resolve to `httpx2`, the SDK's HTTP layer, before they or `httpx` load. For instrumentation, start the application's entry point with `import httpx2` followed by `httpx2.alias_httpx()`.